Working without a framework, Kwame is writing a server for a weather archive. When a client asks which address patterns exist, his code sends back a bare array, and the client cannot use it.

The Model Context Protocol (MCP), version 2026-07-28, defines the wrapper he is missing. A server's successful response to a `resources/templates/list` request is a `ListResourceTemplatesResultResponse`:

```
interface ListResourceTemplatesResultResponse {
  jsonrpc: "2.0";
  id: RequestId;
  result: ListResourceTemplatesResult;
}
```

All three fields are required. `jsonrpc` is the string `"2.0"`, `id` is a `RequestId`, and `result` is a `ListResourceTemplatesResult`. Kwame's array belongs inside `result` as `resourceTemplates`, next to the required `resultType`, `ttlMs` and `cacheScope`. In a sample exchange, the request and the response both carry the `id` `"list-resource-templates-example"`. This type covers only the success case.